After inheriting a museum audio-guide chatbot on Claude Sonnet 5.5, a new maintainer wants to know whether any of the code rewrites earlier parts of a conversation. Reading every file would take days.

The concern is preserved thinking: on this model, a `thinking` block stays valid only while the system prompt, tool set and messages before it come back as they were sent. The `prefix_diff.py` script from the `/claude-api preserved-thinking-migration` workflow has a `--scan` option that greps a repository for the usual culprits behind such breaks.

```bash
python3 <skill-base-dir>/shared/preserved-thinking-migration/prefix_diff.py --scan
```

Run it from the project directory, with the skill's base directory in place of the placeholder. The scan looks at code, which complements the script's other job of diffing consecutive captured request bodies in the parts the check compares. It is dependency-free Python 3 and uses no credentials.